An owner in the middle of a task should still get the document even if no format has been chosen, so Anthropic's Small Business plugin defaults that run to an HTML artifact when the owner prefers to answer later. The plugin's instructions have Claude treat the missing setting like any other gap in context, with one short question asked a single time. To keep the question from coming up again, the reply is stored in the `## Business context` block as the `Output preference` line.